`read()` and `text()` give in-memory access to a file downloaded from the Claude Files API in Python. On the object returned by `client.files.download(file_id)`, `read()` returns bytes and `text()` returns text. Both are methods, so the parentheses are required. Downloading is limited to files created by the code execution tool or by skills. It needs SDK 0.124.0 or later and no beta header, and the Files API is not available on Amazon Bedrock or Google Vertex AI.

```python
import anthropic

client = anthropic.Anthropic()

file_content = client.files.download("file_011CNha8iCJcU1wXNR6q4V8w")
data = file_content.read()  # bytes
```